A repository may have no local branches marked [gone], meaning none that were deleted on the remote yet remain locally. For that case the instruction to Claude reads: "If no branches are marked as [gone], report that no cleanup was needed." Where removals do happen, Claude is to say which branches and worktrees they affected. Both reporting rules appear in the expected behavior of `clean_gone`, a command of the commit-commands plugin in anthropics/claude-plugins-official.